Fatima maintains her team's code review instructions, and after months of additions the main file has reached 900 lines. Most of the growth is detailed language-by-language rule lists that matter only some of the time. The Agent Skills specification gives her a clear target: keep the main `SKILL.md` under 500 lines and move detailed reference material to separate files. The length matters because an agent loads the entire `SKILL.md` once it decides to activate the skill, while other files in the skill directory are loaded only when required. Fatima leaves the core review steps in `SKILL.md` and moves the rule lists into the optional `references/` directory, the conventional place for documentation that agents read when needed.